The Addepar MCP connector, available on the Claude marketplace, supports analysis of a household's portfolio inside Claude. Its listing names four things that users can analyze for a household: holdings, market value, asset allocation and performance. Users ask about these in plain language, and Claude's answers draw on the Addepar data of the user's firm.